**30 minutes, then 1h, then 2h: when an idle session checks in**

Before Claude Code 2.1.236, an idle session whose goal was held up by long-running background work did nothing until the user came back. That release gave the session a schedule for checking in by itself: first at 30 minutes, then 1h, then 2h. The behavior is part of the `/goal` command.